Schemas that were trimmed to stay under the caps on optional or union-type parameters no longer need that trimming on Claude Sonnet 5.6, because those caps don't apply there. The ceiling on tools with `strict: true` in one request also rises from 20, the figure for Claude 5.5 and earlier models, to 256. These are the schema complexity limits for structured outputs and strict tool use in the Claude API. A schema must still respect every other JSON Schema limitation.